**`user.id`, `user.email` and `user.groups` on CLI telemetry**

`user.id`, `user.email` and `user.groups` are the attributes that identify the authenticated user on Claude Code telemetry. In sessions signed in to the Claude apps gateway through `/login`, the CLI reads them from the JWT, the token that the gateway issued, and stamps them on each export. Events logged before the developer signs in do not carry this identity. As with all OpenTelemetry data from Claude Code, the attributes go only to destinations your organization configures and never to Anthropic.